**How do I make a Claude Code hook actually stop something from happening?**

Have it exit with code 2. A hook is a command that Claude Code runs automatically at a point in its lifecycle, and on events that can block, exit code 2 makes Claude Code stop the action. A `PreToolUse` hook that exits 2 blocks the tool call, and a `UserPromptSubmit` hook that exits 2 rejects the prompt.

The message attached to the block is whatever your hook wrote to stderr. There is one override: if the hook also printed JSON that makes a blocking decision, Claude Code shows that decision's reason in place of the stderr text.